**Is `agent=AGENT_ID` fine for production sessions in Managed Agents?**

Pin an explicit version instead. The bare ID string resolves to the latest version, so once anyone calls `agents.update`, your callers pick up the new prompt on their very next session. Any key in the workspace can make that call, and there is no built-in approval step. With a pin, new versions stay invisible to production until you promote one. In the Anthropic Python SDK:

```python
session = client.beta.sessions.create(
    agent={"type": "agent", "id": AGENT_ID, "version": version},
    environment_id=ENV_ID,
)
```

Read `version` from your config. Promotion then means changing that value, and teammates can create v2 or v10 without sending any production traffic to them.